When an admin creates an organization marketplace, the event shows up in the list that the Claude Compliance API returns from `GET /v1/compliance/activities`. The record names the marketplace by its tagged ID in `marketplace_id`. It may also hold an `attestations` array and a `default_installation_preference` value, but both are optional, so code that reads the feed should handle their absence. The `type` of this record is `marketplace_created`.